**Our team answers customers from a shared support address. Can Claude look through that mailbox, or only through mine?**

Claude's Microsoft 365 connector can search it if you connected a work or school account and you have delegate access to that mailbox in Microsoft 365. The same applies to another person's mailbox where you're a delegate. Give the mailbox's email address in your request, for example:

"Search support@example.com for messages about the renewal"

The search follows the access you hold. If your access covers the inbox and not the whole mailbox, Claude searches the inbox. Shared mailboxes aren't included when you connect a personal Microsoft account such as Outlook.com.